**Q: A colleague told me Anthropic's business development team lets Claude Cowork send email replies by itself, with no rep involved. Have I got that right?**

No, the workflow drafts the replies and leaves the sign-off to a person. According to Anthropic's webinar "Claude for Business Development Representatives", the team's inbox had grown from 50 emails a day to hundreds. The business development team used Claude Cowork to turn that inbox into one that drafts replies automatically. Each draft is written in the rep's tone and in the rep's format, and it is described as ready for the rep's sign-off. The automatic part is the drafting, and approval stays with the business development representative.